**Spotting departed users in cost data**

Someone deprovisioned through an identity provider, or whose membership was removed, can still have cost rows in Get Per-User Cost (`/v1/organizations/analytics/user_cost_report`, a legacy Claude Enterprise endpoint). The same holds for a user whose account was deleted outright. Reconciliation remains possible because the tagged `user_id` is still filled in on such rows. One flag marks both deleted accounts and people who have left the organization and its associated organizations: `deleted`, set to true inside the row's `actor` object.